A job that overflows a single context window should be divided, with each piece going to its own session or its own subagent. Anthropic compared both options on an internal defect-search benchmark. Scores were roughly equal, yet having Claude Opus 5.5 dispatch pieces to Claude Sonnet 5.5 subagents saved about a third against running a default-effort Claude Opus 5.5 session for every piece. Claude Fable 5.2 as coordinator scored similarly to Claude Opus 5.5 there for 19% more money. The subagent version is the orchestrator strategy.